**Q: How do I hook Claude Cowork up to the tools my team already uses, and who decides what it can get into?**

Use connectors, which let Claude Cowork work directly with your systems. To set them up, go to Customize → Connectors in Cowork. You control the permissions and access. Cowork is more powerful when it works directly with your systems, so connecting your tools is one of the setup steps for a task such as drafting a PRD (product requirements document) from a problem statement. The other setup steps for that task are trying the optional Product Management plugin and pointing Cowork at a working folder that holds your files.